`stop_reason: budget_reached` is what a Claude Managed Agents session reports when it hits its session budget, the dollar cap on that session's list cost for tokens, web searches and running time. The stop happens at the cap or a fraction past it, so final spend can slightly exceed the budget. The session is paused at that point, and raising the budget resumes it.